**December 7, 2026 and the 12-month rule for Claude credits**

December 7, 2026 divides purchases into two groups for Claude Pro, Max, and Ultra subscribers. Anything bought earlier has no expiration, while purchases made on that day or later generally last 12 months, with different dates in some jurisdictions. The rule governs usage credits, the pay-as-you-go balance spent after a plan's limits are reached. To check a specific date, a subscriber opens the Usage page in Settings; an email from Anthropic also arrives ahead of expiration.